A user choosing among answers in an interactive Claude Code slash command needs to see what each choice does and what it implies. The recommended way to provide that is to offer between 2 and 4 options, give each a specific and clear label, describe what it does, show the trade-offs, and explain all of them equally. Anthropic's plugin-dev plugin sets out this advice for AskUserQuestion, the tool that presents such questions, under "Option Design" in its command-development skill.